**Sending `X-Team: docs` with a CLI request**

With the latest version of the `ant` CLI, a Claude API request can carry headers you define, for example when a proxy or gateway in between requires one. This isn't possible on Claude Models on Google Cloud (Anthropic managed), where the setting is ignored. Elsewhere, write each header as a name, a colon and a value, start a new line for the next, and place them in an environment variable:

```bash
ANTHROPIC_CUSTOM_HEADERS="X-Team: docs
X-Environment: staging" ant models list
```

The variable's name is `ANTHROPIC_CUSTOM_HEADERS`.